Latency is the tradeoff when the key protecting your Anthropic data keys sits in a region outside the US. Such a placement works, yet every encryption operation for Claude Enterprise and Claude Platform is processed by Anthropic in US regions regardless of the key's location. Weigh that when choosing a key region in your key management service for customer-managed encryption keys (CMEK).